**Q: I look after one key in AWS and one in Google Cloud, both used with Claude. What do I run to see the access each one grants?**

Each provider has a command that helps when verification of customer-managed encryption keys (CMEK) fails. On AWS KMS, print the key policy:

```bash
aws kms get-key-policy \
  --region <REGION> \
  --key-id <KEY_ARN> \
  --policy-name default
```

On Google Cloud KMS, check the grant on the key:

```bash
gcloud kms keys get-iam-policy <your-key-name> \
  --project=<your-project-id> \
  --location=<region> \
  --keyring=<your-keyring-name>
```

Replace the placeholders in angle brackets with your own values. On AWS, Anthropic's role needs its access in the key policy itself, which is what the first command prints. On Google Cloud, look for the grant to Anthropic's service account.